**I've got IDs starting with `fdrl_`, `svac_` and `wrkspc_`, plus a UUID. Which goes into which variable in my GitHub Actions job?**

For Workload Identity Federation (WIF), the Anthropic SDK picks up five variables from the job environment, and the prefixes tell you where each ID belongs:

- `ANTHROPIC_FEDERATION_RULE_ID` takes the `fdrl_...` ID of the federation rule.
- `ANTHROPIC_SERVICE_ACCOUNT_ID` takes the `svac_...` ID of the service account.
- `ANTHROPIC_WORKSPACE_ID` takes the `wrkspc_...` ID, and it is required when the rule covers multiple workspaces.
- `ANTHROPIC_ORGANIZATION_ID` takes the UUID of your Anthropic organization.
- `ANTHROPIC_IDENTITY_TOKEN_FILE` is a path and not an ID: it names the file holding GitHub's JSON Web Token (JWT), such as `/tmp/gha-jwt`.

Set them under the job's `env` key.